A chief information officer is about to hire a consultancy for an AI rollout and fears it will arrive with a fixed program that ignores what her teams have built. The division of labor at Cox Communications shows another arrangement. The Claude case study of June 29, 2026 says Accenture expanded the foundation Cox already had rather than imposing a top-down program. It seeded champions across the company's different technology stacks and trained teams to train others. From there, Accenture built the products: the marketing and sales agents, and the harnesses with context and data systems. Cox kept the steering role, directing the work to its highest-value priorities.